**`/list-agents` in Claude Code**

`/list-agents`, also available as `/peers`, lists everyone Claude can message from a Claude Code session: subagents, agent team teammates, and other Claude Code sessions. Each entry comes with the name to use for it. The command is available only in sessions where cross-session messaging is enabled. Two parts of the output require v2.1.239 or later: the teammate rows, and the first line, which shows this session's own name.